**Getting a Claude connector discovered and labeled**

Developers who want other people to find their connector in Claude, and who want it to carry a review label from Anthropic, get both by listing it in the Connectors Directory. Screening without in-depth review results in the **Community** label, while verification results in a checkmark. The connector's set of exposed tools stays the same whether it is listed or unlisted, so the benefits of listing are discoverability and the label.